**Two ways to say that a sync broke**

When a bookshop's supplier sync times out, the error handler in Rafael's agent emits an empty string, the old flag `is_error: true`, and a newly added `status`. He isn't sure which parts belong.

In the Claude API, a `tool_result` with `status: "failed"` says that the call ended with an error, and it means the same as `is_error: true`. He has to choose one. A block can't have both `status` and `is_error`, whatever their values, so `is_error: false` beside a `status` is also out.

The empty string has to go as well. As with `is_error: true`, the `content` of a `failed` result must be text and can't be empty:

```json
{
  "type": "tool_result",
  "tool_use_id": "toolu_07",
  "content": "The supplier sync timed out after 300 seconds.",
  "status": "failed"
}
```